**`jwks_polling_disabled` in Update Federation Issuer**

`jwks_polling_disabled` is an optional boolean body parameter of the Claude API's beta Update Federation Issuer endpoint. Its one use is to re-enable JWKS (signing-key) polling for a federation issuer, a registered external OIDC identity provider, after the system has paused it. Pausing happens automatically. Only `false` is accepted, and a request that sends `true` is rejected.

```json
{"jwks_polling_disabled": false}
```